Format adherence is worth tracking when a flow in a Claude app returns structured output, and it has nothing to measure when the flow returns free text. The same logic applies to the other measurements that an eval can log next to quality: their relevance follows from the product flow. While picking among these side-channel metrics, ask whether any has a limit that the product cannot exceed, for instance a reply due in under 10 s. Such a limit is a hard product ceiling.